**`grant_type=refresh_token` in Zoom User OAuth**

The `refresh_token` grant renews a Zoom User OAuth access token. According to the authentication-flows guide in the partner-built Zoom plugin for Claude, the app sends a POST to `https://zoom.us/oauth/token` with a Basic header built from base64-encoded `CLIENT_ID:CLIENT_SECRET`, sets `Content-Type: application/x-www-form-urlencoded`, and passes its refresh token in the body:

```bash
curl -X POST "https://zoom.us/oauth/token" \
  -H "Authorization: Basic $(echo -n 'CLIENT_ID:CLIENT_SECRET' | base64)" \
  -H "Content-Type: application/x-www-form-urlencoded" \
  -d "grant_type=refresh_token&refresh_token=REFRESH_TOKEN"
```